**MCP Resources: Putting Server Data Straight into the Prompt**

The Model Context Protocol (MCP) lets a server make information available through resources. A resource is information that an MCP server exposes so that a client can include it directly in a prompt. The AI model then doesn't need a tool call to reach the data, which makes resources a more efficient way to provide context.

Reading a resource is an exchange of two messages. The client code sends a ReadResourceRequest to the MCP server, and the server answers with a ReadResourceResult that holds the actual content of the resource.

Three kinds of information come back in the response:

- The content itself, which is text or data.
- A MIME type, a label such as `application/json` that tells the client how to parse the content.
- Other metadata about the resource.

The MIME type matters because one client may read both structured data and plain text documents, and it needs a way to decide how to process each one.

Consider a user who asks about a document held by an MCP server. In one design, the AI model receives the question and makes a separate tool call to get the document's contents before it can answer. With a resource, the client reads the document first and places its content in the prompt. The document is then part of the initial context, so the model can respond about the data immediately, and the experience is smoother for the user.